Dmitri's agent starts slow video-rendering jobs, tells Claude a job is still in progress, and sends the finished result later for the same tool call. After switching models, his requests began failing with HTTP 400. One thing to check is whether the new model accepts async tools.

The Claude API's beta Models API reports this in `capabilities.async_tools` for each model returned by `GET /v1/models`. Async tools cover three things: the `wait_20261101` tool, a `tool_result` whose `status` is `running`, and later results for the same tool call. If `capabilities.async_tools.supported` is false, a request using any one of these gets a 400 from that model. Dmitri reads the flag before routing a rendering job and sends such requests only to models where it is true.